**The `not_available` installation setting**

`not_available` is a value for the organization-wide installation setting of an organization-owned Plugin in a Claude Enterprise organization. Setting it takes the Plugin out of use in a way that can be reversed, which makes it the alternative to the Plugins API's Delete Plugin endpoint (`DELETE /v1/organizations/plugins/{plugin_id}`), whose effect is permanent. Group settings override the organization-wide setting for the members of those groups, so any group settings for the Plugin must also be removed or changed.